To keep a copy of your own skill before you clear it from your list in the Claude apps, save it first. Removal is a real deletion when the skill is one you made or uploaded yourself, and the people you shared it with stop having it too. A saved copy can be uploaded again afterward. In claude.ai or the Claude desktop app, the command that saves it is **Download**, found in the menu at the top of the skill's page, and it should be used before **Remove** or **Delete**.